People affected by a change should hear the reason for it before the details, hear about it early and repeatedly, and get the message through more than one channel. They should also see the losses acknowledged alongside the gains and know where to take questions and concerns. These five guidelines are the Communication Principles of the `/change-request` skill, part of Anthropic's Operations plugin in the knowledge-work-plugins repository.